**One extra argument, no edits to content blocks**

Can a Claude API request be cached while its content blocks stay exactly as written? Yes. Passing a single argument beside `model` and `messages` tells the API to cache whichever cacheable block comes last in the request. That argument is `cache_control={"type": "ephemeral"}`, and this way of using it is known as automatic caching. Developers who need to choose the block themselves use manual cache control instead.

```python
import anthropic

client = anthropic.Anthropic()

reply = client.messages.create(
    model="claude-opus-5-6",
    max_tokens=16000,
    system="You are a guide to this large codebase...",
    messages=[{"role": "user", "content": "Where is the entry point?"}],
    cache_control={"type": "ephemeral"},
)
```